**Q: There are some old detekt violations in the Anthropic Java SDK that nobody has time for this week. I figured I'd open the baseline XML and type in entries for them myself. That's how it works, isn't it?**

The baseline is the right place, but hand-editing is the wrong method. In anthropics/anthropic-sdk-java, the detekt baseline files, `config/detekt/baseline-*.xml`, are for pre-existing violations to be fixed later, and they are regenerated rather than edited by hand. Regenerate them with this script:

```bash
./scripts/detekt-baseline
```

If a finding is a permanent, intentional exemption instead of something awaiting a fix, such as a reflection contract, use `@Suppress("RuleId")` at the declaration, which keeps the reason next to the code.